Jonas, a lab technician automating data cleanup, is happy for his agent to read and edit files unattended, but wants to approve each shell command.

In Claude Managed Agents, a permission policy is set with `default_config.permission_policy` on the toolset and overridden per tool in `configs[].permission_policy`. Jonas allows everything by default and puts `always_ask` on `bash`.

His client then follows the confirmation flow. An `agent.tool_use` event (or `agent.mcp_tool_use` for MCP tools) is followed by `session.status_idle` with `requires_action`, and the waiting ids appear in `stop_reason.event_ids`. The client sends one `user.tool_confirmation` per id, with an optional `deny_message` and a result:

```
result:"allow"|"deny"
```

The same flow applies when a call under the `auto` policy, where the server evaluates each call, comes back undetermined.